**Change notification form for Anthropic's web crawling article**

The change notification form is linked from the Claude Help Center article titled "Does Anthropic crawl data from the web, and how can site owners block the crawler?" Completing the form lets a person be notified of substantial changes to that article. The article covers Anthropic's three web robots (ClaudeBot, Claude-User and Claude-SearchBot), its data collection principles, and how to opt out of crawling.